Each night, a subtitle-translation service wants its agent to push one branch per language, such as `subs/fr` and `subs/ja`, and to update a single branch called `glossary`. The developer also hopes that the agent can tag finished batches and remove old branches.

On a self-hosted Claude Managed Agents server, `git.allowed_push_refs` lists the branches that agents can push to, and every entry sits under `refs/heads/`. Two entries cover the first part of the plan:

- `refs/heads/subs/` ends in `/`, so it allows every branch under it.
- `refs/heads/glossary` has no trailing `/`, so it allows that one branch.

The second part can't be configured. The server always refuses a push that deletes a branch, and it always refuses a push that changes anything other than a branch, such as a tag. No value of `git.allowed_push_refs` lifts those refusals, so tagging and cleanup have to happen outside the agent's pushes.